Streaming with `.get_final_message()` is the default way to call Claude from the Claude API Python SDK, including in applications that show nothing live. The method returns the complete response, the request gains the timeout protection of streaming, and no individual events have to be handled. The body of the `with` block can be one line:

```python
with client.messages.stream(
    model="claude-opus-5-6",
    max_tokens=64000,
    messages=[{"role": "user", "content": "Write a product description"}]
) as stream:
    message = stream.get_final_message()
```